**Server-side compaction as the tool runner's replacement for client-side compaction**

Server-side compaction summarizes a conversation inside the Claude API itself. It takes over from client-side compaction, in which the SDK's tool runner sent an extra request of its own to obtain the summary. Anthropic's TypeScript and Ruby SDKs drop the client-side variant from their tool runners in the releases that use API version `2026-10-21`. Projects in those two languages that move up from `2023-06-01` and relied on the runner to compact the conversation need to switch to the server-side feature.